The last shift note a database administrator received read like a journal: Tuesday this fired, Wednesday that recovered. He finished it without knowing what to open first.

The `handoff` skill in Anthropic's On-Call Kit, the markdown instructions Claude follows to write the weekly note for the incoming on-call, is written against that outcome. It applies the standing rules in the kit's `CLAUDE.md`, especially rules 10 and 11: write for a fresh reader, and lead with what to do. The reasoning is that the incoming on-call missed everything, so the handoff is their entire week's context.

The skill therefore requires the handoff to arrive as work the reader can start. In its words, "here's what happened" without "start here" is "a diary, not a handoff", and the priorities are the point.